**Annotated listing: a museum catalogue guide in Java on Claude Opus 5.6**

The program below sends an exhibition catalogue, held as a base64-encoded PDF, to the Claude API along with long curator's instructions that are marked for prompt caching. The numbered comments are explained underneath.

```java
DocumentBlockParam doc = DocumentBlockParam.builder()
    .source(Base64PdfSource.builder().data(base64String).build())   // (1)
    .title("Spring Exhibition Catalogue")                           // (2)
    .build();

MessageCreateParams params = MessageCreateParams.builder()
    .model("claude-opus-5-6")
    .maxTokens(16000L)
    .systemOfTextBlockParams(List.of(                               // (3)
        TextBlockParam.builder()
            .text(longSystemPrompt)
            .cacheControl(CacheControlEphemeral.builder()
                .ttl(CacheControlEphemeral.Ttl.TTL_1H)              // (4)
                .build())
            .build()))
    .addUserMessageOfContentBlockParams(List.of(                    // (5)
        ContentBlockParam.ofDocument(doc),
        ContentBlockParam.ofText(TextBlockParam.builder().text("Summarize this").build())))
    .build();
```

**(1)** `DocumentBlockParam`, from `com.anthropic.models.messages`, represents PDF input in the Claude Java SDK. `Base64PdfSource` supplies it with PDF data that has already been encoded as base64.

**(2)** A title is optional. Delete this line and the document block is still complete.

**(3)** The curator's instructions go in as a list of `TextBlockParam` objects because a text block accepts `.cacheControl(...)`. The shorter `.system(String)` overload has nowhere to hold cache control, which rules it out for a system prompt that should be cached.

**(4)** `CacheControlEphemeral` is the type that carries the cache control. Its time-to-live call is optional, and `TTL_5M` is the other available value.

**(5)** One user message holds both the catalogue and the request about it. Each item must first be wrapped as a `ContentBlockParam`: `ofDocument(...)` wraps the PDF, and `ofText(...)` wraps a `TextBlockParam`.

`TextBlockParam` appears twice in this listing and is passed differently each time. The system list takes it directly, whereas the user message takes it inside a `ContentBlockParam`.